**Why Claude Code exited before agent view appeared**

You tried to open agent view, the research preview screen for background sessions, turned down a prompt, and Claude Code exited. This happens in a directory you haven't trusted yet. Before agent view opens there, Claude Code asks the same question it asks when you run `claude`. Accept, and trust is saved for the workspace and startup continues; decline, and the program exits. The prompt that `claude agents` displayed is the workspace trust dialog.